**Same request body, two models, two results: Claude Opus 4.6 answers and our Claude Opus 5.6 trial errors out. Both send `"enabled"` thinking. Which one is behaving wrong?**

Neither is misbehaving. On the Claude API, setting `thinking.type` to `"enabled"` turns on extended thinking, the mode with a fixed `budget_tokens`, and support for it varies by model. Claude Opus 4.6 and Claude Sonnet 4.6 still process such requests, although extended thinking is deprecated on both. Claude 4.7 and later models, Claude Opus 5.6 among them, reject `"enabled"` with a 400 error.

Migrate both code paths to adaptive thinking, including the one that still works. Remove `budget_tokens`, set `thinking.type` to `"adaptive"`, and control depth with `output_config.effort`.